**Q: Our gateway needs about five seconds to list its models. Claude Code's `/model` picker doesn't pick up the new ones, and there's no error anywhere. Fix?**

You're hitting the timeout. With gateway model discovery enabled (`CLAUDE_CODE_ENABLE_GATEWAY_MODEL_DISCOVERY=1`), Claude Code sends this request at startup to the Anthropic Messages format gateway in `ANTHROPIC_BASE_URL`:

```
GET /v1/models?limit=1000
```

By default it waits 3 seconds. A gateway that takes longer fails discovery silently, which explains the missing error message. Set `CLAUDE_CODE_GATEWAY_MODEL_DISCOVERY_TIMEOUT_MS` to allow the gateway more time. That variable needs Claude Code v2.1.269 or later, so upgrade first if your developers run an older release. Making the endpoint respond within 3 seconds solves it too.